**Q: How short can a prompt be and still get cached on Haiku 5.5? Mine's about 400 tokens.**

For prompt caching on Claude Haiku 5.5 (`claude-haiku-5-5`), the minimum cacheable prompt length is 512 tokens. A 400-token prompt is below that minimum, so it can't be cached.

Check where your 400 figure came from, though. Haiku 5.5 uses the newer tokenizer shared with Claude 4.7 and later models, and the same text counts as approximately 30 percent more tokens than on Claude Haiku 4.5. A prompt measured at 400 tokens on Haiku 4.5 would land near 520 on Haiku 5.5, close to the 512 threshold, so measure it again for the new model.